`cost.amount` on a Usage and Cost Analytics API cost row grouped by actor is the spend of the member whom that row describes. It is a decimal string in minor units, such as cents, of the currency named in the same row's `cost.currency`. Two other fields on the row say which Claude Enterprise member it is: `group.actor.user_id` and `group.actor.email_address`. A row with an amount of `"12000"` in USD, for instance, records $120.00 of spend.